Terraform refuses to delete or replace the KMS key, bucket, bucket settings and bucket policy of an Enterprise Frontier Safeguards (EFS) Amazon S3 setup, but only for as long as each resource's block is present in the file. Cut a block out, and that resource is destroyed on the following apply. Running `terraform state rm` on each one beforehand preserves them outside Terraform's management. The safeguard in each block is this setting:

```hcl
lifecycle {
  prevent_destroy = true
}
```